Two pieces of information come before any configuration in Claude Managed Agents onboarding: the job the agent should do, and its trigger, which may be a person, an event or a schedule. From the user's account of both, a draft agent config is produced, and the environment and a live test session follow in that order. This opening step, a single open prompt, is the describe step.